A ceramics shop owner chats with a coding agent that is building an order-status helper on Claude Managed Agents. The coding agent runs the sync command in its shell, gets a list of planned changes back, and the helper still does not exist.

That is intended behavior. The `ant` CLI's `ant apply` (version 2.18.0 or later) normally asks yes, no or details at a terminal. A coding agent's shell has no terminal, so the command prints the plan and exits, and it applies changes only when `--yes` is passed.

```sh
ant apply --dry-run -v agents/order-status.md   # show this to the owner
ant apply --yes agents/order-status.md          # only after she agrees
```

The flag stands for the owner's approval, not the coding agent's. The coding agent shows her the dry-run plan and adds `--yes` only once she says to go ahead.